A message in an Office add-in saying that Claude is unavailable for a document or email is what people see when the item carries a blocked Microsoft Purview sensitivity label. The Microsoft 365 connector handles the same situation another way: Claude itself receives a notice in place of the content when it attempts to open the item. Both behaviors belong to label blocking in Claude Enterprise.